An admin who wants to know which Claude Enterprise members need a different spend limit should begin with spend data and look at limits afterward. Spend across a chosen date range, broken down per member, comes from the cost endpoint of the Usage and Cost Analytics API. That report narrows the organization down to the people who deserve attention. For each of them, the admin then reads the limit currently in force through the Spend Limits API, which is exclusive to Claude Enterprise organizations, by calling `GET /v1/organizations/spend_limits/effective`.